A software house gives its engineers Claude Desktop for coding only, with Chat and Cowork switched off by two configuration keys. Its administrator is tidying old settings and is about to delete both.

He should set a replacement first. Claude Desktop v4.16336.0 (2026-11-03) deprecated the third-party (3P) settings `coworkTabEnabled`, `chatTabEnabled` and `chatAdvancedFileAnalysisEnabled`. `desktopHome` replaces all three, and the app was set to stop reading them at 12:00 PM PT on December 17, 2026.

Where the old keys keep both Chat and Cowork off, removing them turns both on unless `desktopHome` is `off`. The safe order for a coding-only setup is to set `desktopHome` to `off` and then remove the deprecated keys.